**The `/code-review` workflow's merged cleanup finder**

The `/code-review` workflow in Claude Code had five separate cleanup finders before version 2.1.196. That release merged the five into one. According to the Claude Code changelog, the merge cut token usage by roughly 25%. The workflow is the one started with this command:

```
/code-review
```